Filtering search results with code before Claude reads them (dynamic filtering, from `web_search_20260209` on) can be used on the Claude API, on Claude Platform on AWS and on Claude Models on Google Cloud (Anthropic managed). One more platform qualifies with a condition attached: the deployment must be hosted on Anthropic. That platform is Microsoft Foundry, where web search is stable and the general listing covers just the basic `web_search_20250305` tool with no dynamic filtering.